**Inventory time: we have a Managed Agents deployment, an Agent SDK service, and a job that only calls models without preserved thinking. Which need prefix-check work?**

Possibly none. The prefix check tests whether `system`, `tools`, or earlier messages changed after Claude produced a thinking block that's being sent back.

- **Claude Managed Agents:** nothing to change when it manages the conversation history. The same goes for Claude Code and claude.ai.
- **Claude Agent SDK:** nothing to change when the SDK manages the history, on one condition: the system prompt you give the SDK stays the same.
- **The job:** nothing to change, since an application that calls no model with preserved thinking isn't affected.

The Agent SDK service is the one to inspect, so verify that its system prompt doesn't vary.